**Handing Claude a stack of passages, or checking how it cites them**

A developer has a dozen retrieved passages to process together, or wants to verify citation behavior using text whose wording is known in advance. Neither job needs a search tool. On the Claude Messages API, both are handled by putting the passages in the user message as `search_result` blocks next to the question, an approach called top-level search (Method 2). All blocks in the request need the same citation setting. Managed Agents does not accept this form, as its `user.message` events cannot carry search results.